# Troubleshooting: an inherited Claude Desktop configuration that looks wrong

These checks apply to Claude Desktop managed configuration, delivered as MDM keys (plist or registry) or as JSON (local file or bootstrap remote configuration).

**The profile contains `isDxtEnabled` or `isDxtSignatureRequired`.** Both keys were renamed. The baseline listed under v1.3036.0 (2026-04-16) had the boolean `isDesktopExtensionEnabled` in place of the first, to allow desktop extensions, and the boolean `isDesktopExtensionSignatureRequired` in place of the second, to require signed extensions.

**The profile sets `requireCoworkFullVmSandbox`.** This key, described as requiring a full VM sandbox, appeared as deprecated under v1.3036.0.

**The gateway auth scheme has an unfamiliar value.** The enum `inferenceGatewayAuthScheme`, added in v1.3036.0, listed `auto`, `x-api-key`, `bearer` and `sso`. Its JSON path was `inference.credential.authScheme`.

**The gateway's SSO identity provider block may be misplaced or mistyped.** The object `inferenceGatewayOidc` first shipped in v1.6889.0 (2026-05-08), so compare that version with the installed one. In JSON it belonged at `inference.credential.oidc`. The fields `issuer`, `authorizationUrl`, `tokenUrl`, `clientId` and `scopes` were strings. `redirectPort` was an integer, `appendOfflineAccess` was a boolean, and `bearerTokenType` took `id_token` or `access_token`. A `scopes` value written as an array does not match that shape.

**Installed versions are not advancing.** Look for the baseline boolean `disableAutoUpdates`, which blocked auto-updates. The related integer `autoUpdaterEnforcementHours` defined the auto-update enforcement window.